A founder's assistant types "restructure our team for AI" into a home-built planning agent and wants a finished proposal in one run, with no questions coming back. She wonders which model to pick and what the prompt should contain.

The Claude Cookbook chief of staff notebook, built on the Claude Agent SDK in Python, uses `MODEL = "claude-opus-5-5"` (Claude Opus 5.5) for plan mode, the `permission_mode="plan"` setting in which the agent plans without executing. Its reason is that Opus excels at complex planning tasks. Because this model prefers explicit information, the prompt spells out the company context:

```text
- Current engineering team: 25 people (Backend: 12, Frontend: 8, DevOps: 5)
- Monthly burn rate: ~$500K, Runway: 20 months
- Senior Engineer compensation: $180K-$220K + equity
```

It ends with "Use the company context provided above - do NOT ask clarifying questions". The assistant can substitute her own company's figures.